**First try got a 502, second got a 429, now it's on hold**

*I thought a `429` keeps a Linked billing refresh token safe. Why did the Python sample freeze this customer?*

The `502` left the outcome unknown: the token may already be replaced. Anthropic's sample for Claude Platform OAuth (beta) allows one repeat after such a lost refresh, and only a `200` clears it. The hold (a stored flag that blocks further sends) stays and `RefreshOnHoldError` is raised if the deadline passed, the repeat hit a transport error, or it returned another status.

```python
SECOND_REQUEST_DEADLINE_SECONDS = 4

if time.monotonic() - started > SECOND_REQUEST_DEADLINE_SECONDS:
    raise hold_error(connection_id, "A refresh got no usable answer.")
```

`started` is the `time.monotonic()` reading from before the first request, and `hold_error()` builds the exception. Keep the deadline under the 10-second read timeout, so a timed-out request is never resent.